Community discussion about Model Context Protocol (MCP) tool names highlighted a need for flexibility, since uppercase letters, underscores, dots and slashes were used by many tools and clients for namespacing or clarity. Patterns from major clients, including VS Code and Claude, along with common programming and API conventions, shaped a character set broader than the common lower-kebab-case style. That set became part of SEP-986, created on 2025-07-16, which records the accepted design and does not track later protocol changes.